`managed-agents-2026-04-01` is the beta header required for using web domain restrictions through Claude Managed Agents. Those restrictions are the `allowed_domains` and `blocked_domains` lists on the `web_search` and `web_fetch` entries of the agent toolset. No other beta header is required for the feature. The header applies to Managed Agents and not to the Messages API, where web domain restrictions have the status Available.